`javaAgentJarPath` is a macOS and Linux option of Anthropic Sandbox Runtime (srt), the OS-level sandboxing tool published as `@anthropic-ai/sandbox-runtime`. Its value is the absolute path to `srt-proxy-agent.jar`, the JVM agent that is injected via `JAVA_TOOL_OPTIONS`. Only consumers that bundle sandbox-runtime and ship the jar separately need to set it. A normal npm install finds the jar under `vendor/java-proxy-agent/`.